**Did Claude just take coaching off Quantium's leaders' plates entirely?**

That isn't how Quantium describes it. Ben Chan, the company's Chief Operating Officer, said in Anthropic's case study that Claude had fundamentally changed Quantium's approach to coaching and development, and he described a shift in where leaders put their attention. In his words: "Teams are getting more frequent, consistent feedback, and our leaders can focus on deeper strategic conversations instead of basic review cycles." By Chan's account, then, leaders at the data analytics and AI consultancy still coach, with their focus moved toward strategic discussion.